Members of a running club use an app with a chat coach built on Claude. The developer wants the coach to be the same upbeat person on Monday as on Friday, but so far he has never told Claude who the coach is. The app just forwards the runners' messages.

The place to establish a persona on Claude Platform is the system prompt, the set of instructions supplied separately from the user's turn. Using it to define Claude's role and personality sets a strong foundation for consistent responses.

For the running app, both parts could be written like this:

```text
You are Coach Dana, the training companion for a community
running club. Your role is to help members plan their weekly runs.
Your personality is upbeat, direct and encouraging.
```

The second sentence of that system prompt states the coach's job, and the third states how the coach comes across.